Where should video setup start, and where should it be torn down? Priya, who codes a chess club's Vue 3 site, asks this because members open the coaching page and then click away to the tournament tables.

The Vue 3 pattern for the Zoom Video SDK in the Zoom plugin for Claude (anthropics/knowledge-work-plugins) ties both jobs to the component's lifecycle hooks. In `onMounted`, it creates the client with `ZoomVideo.createClient()`, initializes it, stores it in the `client` ref and registers event listeners. In `onUnmounted`, it leaves the session first and destroys the client afterwards. The handlers named below are the example's own functions.

```typescript
onMounted(async () => {
  const zmClient = ZoomVideo.createClient();
  await zmClient.init('en-US', 'Global', { patchJsMedia: true });
  client.value = zmClient;

  zmClient.on('user-added', updateParticipants);
  zmClient.on('user-removed', updateParticipants);
  zmClient.on('user-updated', updateParticipants);
  zmClient.on('peer-video-state-change', handleVideoChange);
});

onUnmounted(async () => {
  if (client.value) {
    await client.value.leave();
    ZoomVideo.destroyClient();
  }
});
```